**I administer Claude Code for our company. Can I control Code Mode centrally, either banning it or rolling it out to everyone?**

You can ban it, but you can't roll it out. Code Mode is the experimental feature in which Claude writes JavaScript that makes several tool calls in one step. To keep everyone in your organization from using it, add the variable with the value `0` to your managed settings:

```json
{
  "env": {
    "CLAUDE_CODE_EXPERIMENTAL_CODE_MODE": "0"
  }
}
```

Managed settings can't turn Code Mode on for your users. Two cautions apply to the block. If you already deploy a policy, add the variable to that policy instead of creating a new higher-ranked source. If users can connect through a cloud provider, deliver it through MDM or a managed settings file.